**Claude Code's search tool**

Claude Code has a search tool among the tools it uses to navigate a codebase. When Claude Code needs to understand something about your code, it uses this tool to search through the codebase, and it reads files on command. It does not consult a full index of the project or a vector database, since it uses neither of those to store information about your codebase.